**`effort` comes ahead of any model switch**

`effort` is the Claude API setting to reduce first when thinking and tool calls dominate spend and the eval has headroom, meaning scores leave room above the quality bar. The second step is to check for a newer model in the same tier. Dropping to a lower tier comes only after that. Since each of these moves trades capability directly for cost, they proceed one notch at a time, measured against the eval.